**Most of the long documents I hand Claude are irrelevant to the question I'm asking. Is there a prompt trick to keep it on the parts that count?**

Ask Claude to quote the relevant passages first and to do the task afterward. Extracting quotes helps it focus on the relevant content and ignore the rest of the document. One pattern uses two output tags, `<quotes>` for the passages and `<info>` for findings based on them. In a physician's assistant prompt, this instruction follows the documents:

```text
Find quotes from the patient records and appointment history that are relevant to diagnosing the patient's reported symptoms. Place these in <quotes> tags. Then, based on these quotes, list all information that would help the doctor diagnose the patient's symptoms. Place your diagnostic information in <info> tags.
```

The technique suits long document tasks on current Claude models, including Claude 4.6 and later models and Claude Haiku 4.5.